**How the Anthropic Terraform provider's examples are organized**

The Anthropic Terraform provider, which is in public beta, manages an Anthropic organization and its Claude Managed Agents resources as code. Its GitHub repository, `anthropics/terraform-provider-anthropic`, has an `examples` directory, and each example listed in that directory's README is a complete configuration that can be copied and run.

The examples fall into two groups that match the provider's two jobs. Organization examples create things such as workspaces, members and service accounts. Claude Managed Agents examples create agents and the resources around them.

Each group has its own credential rules. On the organization side, the `quickstart` example in `examples/organization/quickstart/` creates a workspace with one member, and it accepts either an `org:admin` profile or an Admin API key. On the Managed Agents side, the examples need an API key or a profile for the target workspace. One Managed Agents example departs from that rule: `bedrock` needs AWS credentials.

Both groups contain an example called `quickstart`, so the directory path tells them apart. The one under `organization/` is about a workspace and its member, while the one under `managed-agents/` belongs to the agent examples.

Two further folders in `examples` serve a different purpose. The files in `resources/` and `provider/` are the snippets that appear on the reference pages in `docs`. A reader who wants a full configuration to apply looks under `organization/` or `managed-agents/`, and a reader who wants the code shown on a reference page looks in `resources/` or `provider/`.